**A "still starting" spinner that never ends**

A sports-data company's dashboard shows transcripts of Claude sessions. Whenever one isn't found, the page displays a spinner and polls again, assuming the session is warming up. For sessions on developers' laptops, the spinner turns forever.

The Compliance API separates local sessions, which run on users' machines, from remote sessions, which run in the cloud. A remote session can have the `status` `pending` while it is provisioned. It has no transcript yet, and its messages endpoint returns 404 until the session starts, so waiting makes sense there.

Local sessions have no provisioning (`pending`) state. As a result, the 404 message `Local session not found.` has no transient form. The dashboard should keep the spinner only for remote sessions that `GET /v1/compliance/apps/sessions/remote` reports as `pending`, and check a missing local ID against `GET /v1/compliance/apps/sessions/local` instead of polling.